The first sign-in to Claude Code with a Claude Console account changes the member's organization: Anthropic automatically creates a new workspace in it. From then on, the API keys, usage and rate limits that belong to Claude Code are isolated from the organization's other Claude API workloads. Keys there are minted per user at sign-in and cannot be created manually from the Console. This automatically created workspace is the Claude Code workspace.